**Comparing the workflows of D&B Risk Analytics with its tool names**

In its Claude marketplace listing, Dun & Bradstreet says that the D&B Risk Analytics plugin lets teams run risk workflows including KYC/KYB (know your customer and know your business), entity resolution, screening and alert triage. The company attributes this to relationship-aware business context taken from the D&B Commercial Graph™. The listing does not assign tools to workflows, but the vocabulary of the description can be set beside the tool names.

**Screening.** This word appears in the description and in four identifiers: RAScreeningSubjectsTool, RAScreeningMatchesTool, RAScreeningEventsTool and RAScreeningAlertsTool.

**Alert triage.** "Alerts" occurs in RAScreeningAlertsTool and in RADnBAlertsTool. RANotificationsTool is listed between those two.

**Relationship-aware context.** Four names concern ties between businesses or their owners. They are RACorporateLinkageTool, RACounterpartiesTool, RAControlAndOwnershipTool and RAUltimateBeneficialOwnerTool.

**KYC/KYB and entity resolution.** Neither phrase appears in any tool name, so these workflows are named only in the description.

**Subjects found in tool names but not among the example workflows.** Seven tools refer to scoring, a risk engine or particular kinds of business information: RAFinancialTool, RACyberRiskTool, RAESGTool, RADiversityTool, RARiskEngineTool, RACompositeRiskScorecardTool and RAScoreAndRAtingsTool. Since Dun & Bradstreet closes its list of workflows with "and more", the four it names are examples rather than the full range it claims for the plugin.